**Why a proxy's machine contacts `downloads.claude.ai`**

Connections to `downloads.claude.ai` can come from a Claude Tag self-hosted Agent Proxy setup for two reasons. On a VM, the proxy's own Claude Code is installed and updated from that address and from `claude.ai`. The proxy's `doctor` command also tests whether it can reach `downloads.claude.ai`. The proxy binary comes from elsewhere: the proxy's Claude Code downloads it from the Anthropic API, both on a VM and in Kubernetes. The self-hosted Agent Proxy, which serves sessions in a self-hosted environment, is in public beta.